**`type` and web settings in MCP tool entries**

The `type` field has no place inside the `configs` items of an `mcp_toolset` in Claude Managed Agents (beta), which sets these items apart from entries in the built-in agent toolset. The enclosing toolset object still has `"type": "mcp_toolset"`. The web settings available on the `web_search` and `web_fetch` tools likewise do not apply to Model Context Protocol tools. A per-tool item is limited to `name`, `enabled` and `permission_policy`.